**Why the stream opens before the message is sent (Managed Agents, Rust)**

A client that sends its user message first and connects afterwards misses whatever the session emitted in between, because a Claude Managed Agents event stream doesn't deliver earlier events. Rust code on the beta API avoids the gap by awaiting `events.stream(&session.id)` before it sends anything. It then pulls events in a `while let` loop over `stream.try_next()` and dispatches each one with `match`.

```rust
use anthropic::types::beta::sessions::events::{BetaManagedAgentsEventParams, EventSendParams};

let events = client.beta().sessions().events();
let mut stream = events.stream(&session.id).await?; // first
let message = BetaManagedAgentsEventParams::user_message("Write a script that prints the first 20 primes");
events.send(EventSendParams::builder().session_id(&session.id).events([message]).build()).await?; // second
while let Some(event) = stream.try_next().await? { // third
    match event {
        _ => {} // replace with one arm per event type
    }
}
```